A product marketer must announce one feature twice: in a quick message to the sales team and in a presentation for engineers at a customer. He wants to know what should change between the two.

In Tribe AI's Brand Voice plugin for Claude Cowork, the brand-voice-enforcement skill keeps the voice (the brand's personality) fixed and adjusts tone, which adapts by content type and audience. Claude is told to use the tone-by-context matrix from the user's brand guidelines to set three dimensions:

- **Formality**: how formal or casual the piece should be.
- **Energy**: how much urgency or enthusiasm it carries.
- **Technical depth**: how detailed or accessible it is.

The marketer's message and his presentation differ in both content type and audience, so each gets its own reading on all three dimensions. The actual levels come from his company's matrix, since the skill supplies the dimensions and not the values.